Task 3, Valuation Analysis, is the third of five tasks in the initiating-coverage skill, which belongs to the equity-research plugin in Anthropic's `anthropics/financial-services` GitHub repository. Its job is to value the company being covered. It applies discounted cash flow (DCF) analysis and a comparison with comparable companies, and it adds precedent transactions when they are applicable. The skill has Claude check that the financial model is accessible, load the detailed instructions from `references/task3-valuation.md`, run the valuation workflow and deliver the analysis.